Working down a checklist for replacing a bucket's encryption key, an ops engineer at a plant-identification app has given Anthropic's roles access to the new key and wonders whether the key's own policy needs anything for an AWS service as well.

It does. For an Amazon S3 bucket used as customer-owned storage with Enterprise Frontier Safeguards (beta), the policy of the new KMS key must let Amazon S3 call this action:

```
kms:GenerateDataKey
```

The permission is there so that S3 Inventory can deliver its daily reports. The key policy in Anthropic's setup file already grants it, which makes that file the model to follow.

This step belongs to the key-change procedure for IAM roles created with your own tooling. It comes after deleting the External Storage and updating every role except `media-erasure`, and before switching the bucket's default encryption and registering and activating the bucket again.